**My connector was approved, but I can't find it in Claude's Connectors Directory. I assumed approval meant it went live?**

Approval and listing are separate steps. After Anthropic approves your MCP connector, open the developer portal at claude.ai/directory/manage, go to the connector's page, and select **Publish**. That action is what lists it in the Connectors Directory.

One exception can hold you back. If you selected **Users connect to different URLs** in the portal's Connection step and chose one of its options, the listing can be published only once it carries the **Verified** label. The default approval is as a Community connector, which isn't enough for that kind of listing.

If the **Publish** button isn't visible to you, ask an organization Owner or someone with the **Directory** permission to publish the connector.